**Q: Nobody watches my nightly reviewer. Is there a way to verify from the log that run 2 really continued run 1's session?**

The Claude Cookbook's scheduled repository reviewer recipe, written for the Python Claude Agent SDK, checks the follow-up reply against the first run and prints a `RESUME-LINK` line with three fields:

- `same_session` says that the two runs share one session, which shows that the resume itself worked.
- `prior_review_id_echoed` says that the follow-up named the first review's id.
- `recalled_findings` counts how many of the first run's finding ids the follow-up carried back.

When all three hold, the reviewer answered from the review it already did. When one of them fails, the code prints a `RESUME-LINK-BROKEN` marker on its own line.